Two skill chains in the claude-for-manufacturing plugin pass a nonconformance report from one skill to the next. Chain 2 goes from inspection to CAPA, meaning corrective and preventive action, and chain 5 goes from supplier escape to alternate source. In both, `ncr-writeup` produces the report and `root-cause-capa` reads it. The document that fixes the shape of this handoff is the NCR contract, version 4, kept at plugins/claude-for-manufacturing/shared/contracts/ncr.md in the anthropics/claude-plugins-official repository on GitHub.